An engineer who inherits a script built on Claude Platform's legacy reports has a documented path forward in the form of a migration table. The move raises a second question, namely which credentials to send, and Anthropic answers it by organization type and by platform. The destination of that migration is the Usage and Cost Analytics API, a set of usage and cost endpoints that are called with a beta header.